Task 2 of the initiating-coverage skill, in Anthropic's anthropics/financial-services repository, prescribes text colors for the Excel financial model and labels the scheme "Industry Standard". Blue text marks hardcoded inputs that the user can change. Black text marks formulas and calculations. Green text marks links to other sheets. Red text marks errors or flags, which should be resolved.